"🔴 Red flag: Confidentiality clause imposes obligations on both parties" is the wrong response to a standard mutual confidentiality clause that lasts 2 years. A mutual non-disclosure agreement (NDA) of that kind is the market norm, and raising it as a red flag ruins the signal-to-noise ratio of the review. This is the position of the contract-review gotchas file in Anthropic's Small Business plugin, which shows that line as its Bad example and has the skill pass over the clause.